**Q: What versions do I need for `/ship` and `/steward`? Windows laptop, Bitbucket repo.**

Both Claude Code commands run in your local clone, and the minimum versions depend on your host and platform:

- **GitHub**: Claude Code v2.1.333 or later
- **GitLab, Bitbucket, Azure DevOps**: Claude Code v2.1.348 or later
- **git**: 2.38 or later
- **Native Windows**: a watch needs Git for Windows and Claude Code v2.1.339 or later

A watch is the phase in which Claude keeps checking the pull request and pushes fixes. For your setup, install Claude Code v2.1.348 or later, which satisfies both the Bitbucket minimum and the native Windows minimum. Add Git for Windows, and confirm that git is at 2.38 or later.